Risk detection on a self-hosted Claude Managed Agents server sends email about flagged sessions under one condition: a daily check finds new high-risk ones. A check that fails sends no email, and neither does a check that reaches the spend limit. When a server restart makes a daily check fail, the email waits for the next daily check.